**Just installed Claude Code. Do I need to add Anthropic's plugin marketplace myself before I can install anything?**

Usually not. Claude Code adds Anthropic's official plugin marketplace for you the first time you start an interactive terminal session. A marketplace is a catalog that lists plugins and where to fetch each one, and you can then install from the official one by name, for example `commit-commands@claude-plugins-official`.

One exception applies: a managed policy can block it, in which case Claude Code doesn't add it. Organizations can allowlist or block marketplaces through managed settings. To check what you have, run `/plugin` in a terminal session and look at the **Discover** tab, which lists plugins from your marketplaces.